Devi, a data engineer, is loading her company's Claude projects into a warehouse table. She notices that identifiers do not all begin the same way and considers splitting each one at the underscore to work out what sort of project it is.

That approach is unsafe. In the Claude Compliance API, a project's `id` is opaque, meaning its internal structure should not be interpreted. More than one prefix is in use: `claude_proj_` and `chan_`. Devi should store each identifier intact and compare identifiers as whole strings when she joins or deduplicates rows.

For the project's kind, the field to read is the boolean `is_coordinated`, not the prefix. When it is true, the project's conversations are remote sessions, and when it is false, they are chats.